# Troubleshooting: an MCP agent misses changes and never finds out

**Symptom.** A Model Context Protocol (MCP) client watches for changes with `notifications/resources/updated` or one of the `list_changed` notifications. After a dropped connection, the agent carries on as though nothing happened while it was offline. Even when connected, it learns only that something changed, not what.

**Cause 1: delivery needs a live stream.** As SEP-3415 (created 2026-10-05) explains, these notifications are sent only on an open `subscriptions/listen` stream. A client that is disconnected receives nothing.

**Cause 2: there is nothing to resume from.** The notifications have no cursor. Whatever occurs during the disconnect is lost, and the client has no means of detecting the gap.

**Cause 3: the notifications are content-addressed.** `notifications/resources/updated` reports that a URI changed, and the `list_changed` family reports that a list changed. With no subscription arguments, payload schema or payload, neither can say "a P1 incident was created for service X".

**Fix.** Use the Events extension that SEP-3415 defines, identified as `io.modelcontextprotocol/events`, if the server offers it. Event occurrences include a `cursor`, an opaque value defined by the server that lets a client resume after a disconnect.

Two checks apply before relying on it:

1. **Protocol revision.** Events is defined for revision `2026-07-28` and later. It depends on per-request client capabilities, `server/discover` and `subscriptions/listen`, and earlier revisions lack these.
2. **Replay support.** Replay is optional for each event type, so resuming does not guarantee that every missed event is delivered. `truncated: true` signals that events were skipped, and the client should watch for it instead of assuming that it has a complete history.